The Skills API, made up of the `/v1/skills` endpoints, is how custom Agent Skills are created and uploaded for use on the Claude API. A custom Skill is your own package of instructions and optional resources, built around a `SKILL.md` file. Once uploaded, it is used like a pre-built Skill: a Messages API request lists its `type` and `skill_id` in `container.skills` and includes the code execution tool.